**Briefing: computer use in Claude Code reaches beta on Team and Enterprise plans**

On December 4, 2026, Anthropic posted an entry to the Claude changelog titled "Computer use in Claude Code is now in beta on Team and Enterprise." The entry was labeled Beta, filed under the department "IT and admins," and tagged for two account types, Team and Enterprise.

*What the feature does.* Computer use in Claude Code lets a user direct Claude to click and type in desktop apps. Anthropic described its scope as the desktop apps the user approves, so the person directing Claude chooses which applications it works in.

*Where it runs.* Anthropic tagged the release for two surfaces, Desktop and CLI (the command-line interface), and named the operating systems for each:

- In Claude Desktop, computer use works from the Code tab, on both Mac and Windows.
- In the terminal, it works on Mac.

A Mac user therefore has two entry points, while the one named for Windows is the Code tab in Claude Desktop.

*Release status.* As of the December 4, 2026 announcement, the feature was a beta, and Anthropic said it was rolling out gradually to eligible Team and Enterprise organizations. Two qualifiers in that statement matter when reading it: the rollout was gradual, and it was directed at eligible organizations on those two plans.